Sending a file and receiving a file are separate interfaces in the Zoom Video SDK for Linux. The API reference that comes with the Zoom plugin for Claude names `IZoomVideoSDKSendFile` for the sending side and `IZoomVideoSDKReceiveFile` for the receiving side. One more class completes its File Transfer category: the base information for a file transfer is represented by `IZoomVideoSDKFileTransferBaseInfo`.